**Events dated inside a period that should be empty**

A developer at a recipe-box delivery company maintains a job that copies Claude activity events into a data warehouse. The company switched recording off for ten days. After it came back on, the job picked up a few events from those ten days, and he suspects a timestamp bug.

His organization is enrolled in Access Transparency, which explains the rows. For enrolled organizations, Access Transparency events continue to be recorded while the Compliance API is off. They just can't be read during that time. Once the Compliance API is on again, the Activity Feed, its stream of activity events, returns them:

```
GET /v1/compliance/activities
```

Ordinary Activity Feed events behave differently: new activity isn't recorded while the Compliance API is off, and it can't be recovered. The job should therefore keep the Access Transparency events from the off period and not wait for the other activity to arrive.